Priya, a data analyst at a logistics firm, builds the monthly report on how staff use Claude. One conversation in her data stretched across a week, and she needs to know on which days it adds to the usage numbers.

The Claude Enterprise Analytics API now has a rule for this. A chat in Chat and Cowork unified counts as a session on each UTC day that Claude successfully runs a Bash command, or creates or edits a file, in that chat. Suppose Claude creates a file in a chat on Monday and successfully runs a Bash command in the same chat on Thursday. That chat counts as a session on both days. Days follow UTC (Coordinated Universal Time), so Priya should use UTC dates instead of her office's local dates. The change is rolling out gradually.